**We're on Microsoft Entra ID. If the port changes every time someone signs in to Claude Desktop on 3P with Workforce Identity, what redirect URI am I meant to register?**

Register `http://127.0.0.1/callback`, with no port, and leave the `redirectPort` field of `inferenceVertexWorkforceOidc` unset. That works for any IdP that permits loopback redirect URIs on any port, which is the native-app pattern from RFC 8252. Entra ID supports it under the **Mobile and desktop applications** platform, so add the URI there. The operating system then chooses a port for each browser sign-in to Google Cloud's Agent Platform (formerly Vertex AI). IdPs that insist on an exact URI, such as Okta or PingFederate, need a fixed port instead.